**Questions and answers: getting a code modernization project started**

*Whose advice is this?*
It comes from Jonah Ezekiel and Lexie Tonelli, whose article "How to prepare for AI-driven code modernization projects" Anthropic published on September 23, 2026. The piece covers Claude Code projects for critical systems and regulated enterprises. It appeared in the Notes from the Field series, where Anthropic forward deployed engineers share best practices inspired by real customer deployments.

*What usually holds a project back at the start?*
The main challenge is usually building consensus and commitment among the teams that own the system and the teams that depend on it. Budgets also remain hard to estimate, which leads to inertia even though tools like Claude Code have shortened timelines.

*What do stakeholders disagree about?*
Often it is the type of modernization. In the authors' experience, people closest to production prefer a transform, which swaps the stack and holds behavior constant, to contain risk. Engineers wanting to pay down tech debt and business stakeholders with new requirements often prefer a reimagine, a rebuild with modified behavior. The authors find both views reasonable, but if left open the question returns as a dispute over whether a change is "correct." Settling it early costs some friction and streamlines the project.

*What should the business case rest on?*
The authors say cost reduction has not been the driving goal of most projects in their experience, and that risk reduction is often the most important benefit. A system with unpatched vulnerabilities can suffer a cyber breach or an outage that endangers the business, and an unsupported runtime or a dwindling group of knowledgeable engineers adds to the danger.

*How does the business case help?*
Building it and setting goals, often at leadership level, makes consensus easier. When stakeholders disagree over how much risk a change can carry, the risk of not modernizing is the counterweight.